**The typescript-lsp Plugin for Claude Code**

Anthropic's `claude-plugins-official` GitHub repository holds Anthropic's own plugins for Claude and the marketplace of the same name for Claude Code. Its `plugins` folder is reserved for internal plugins that Anthropic develops and maintains, and one of the plugins there is typescript-lsp.

The typescript-lsp plugin is a TypeScript/JavaScript language server for Claude Code. A language server is a program that supplies code intelligence for a programming language, and the plugin's README gives three examples of what this one provides: go-to-definition, find references, and error checking. Go-to-definition locates the place where a name is defined, find references lists the places where a name is used, and error checking reports problems in the code.

Eight file extensions are supported, covering both languages. In the README's order they are `.ts`, `.tsx`, `.js`, `.jsx`, `.mts`, `.cts`, `.mjs`, and `.cjs`.

The installation instructions in the plugin's README concern the TypeScript language server itself, which is installed globally. With npm, the command is:

```bash
npm install -g typescript-language-server typescript
```

This single command names two packages, `typescript-language-server` and `typescript`, and installs both of them. For further reading, the README links to the `typescript-language-server` page on npm and to the project's GitHub repository at `https://github.com/typescript-language-server/typescript-language-server`.